A crossword-clue generator asks for a tiny JSON object, and now and then the reply is reported as having run out of room. The developer reaches Claude through OpenAI SDK compatibility and uses structured outputs to hold replies to a schema. He assumes that `finish_reason` `length` always means the token limit.

It has a second meaning there. Models later than Claude 5.5 can stop with `schema_enforcement_failed` when a response doesn't match the schema, and OpenAI SDK compatibility reports that as `finish_reason` `length`, the same value as at the token limit. The value alone doesn't tell the two causes apart.

In either case the output might not match the schema, so it shouldn't be parsed. A cut-off at the limit calls for a higher `max_tokens`, while a schema enforcement failure calls for discarding the response and resending the request.